Noor's support-call app needs a participant panel that shows everyone's name, marks the host, and indicates whose camera or microphone is on. She wonders whether she needs separate code for herself and for other people.

She does not, because in the Zoom Video SDK remote users have the same methods as the local user. The Zoom plugin's Windows guide (anthropics/knowledge-work-plugins) shows that `getSessionInfo()` returns an `IZoomVideoSDKSession*`, which provides `getSessionName()`, `getSessionID()`, `getSessionHost()`, `getMyself()` for the local `IZoomVideoSDKUser*`, and `getRemoteUsers()` for a vector of the other participants.

Any user object supports `getUserID()`, `getUserName()`, `isHost()`, `isManager()`, `getVideoStatus()`, `getAudioStatus()`, `getShareActionList()` and `getRemoteCameraControlHelper()`, so one routine can draw every row.

```cpp
IZoomVideoSDKSession* session = sdk->getSessionInfo();
IZoomVideoSDKUser* me = session->getMyself();
IVideoSDKVector<IZoomVideoSDKUser*>* others = session->getRemoteUsers();
```